**Why the planning session landed at 10am**

In Anthropic's calendar agent example for the Claude API, a user wants an hour of planning time on March 30, 2026 that clashes with nothing. `claude-opus-5-6` reports an existing 2pm to 3pm meeting and schedules the planning session from 10am to 11am, clear of it. The agent could do this because it had a way to read the day as well as a way to write to it. Its `tools` array contained both `list_calendar_events` for viewing and `create_calendar_event` for booking.